"7 of 10 users" is specific where "Most users" is vague, and that contrast illustrates the advice to quantify research findings where possible. A second contrast separates what was seen from what is concluded: "The button placement is confusing" is an interpretation, whereas "5 of 8 users clicked the wrong button" is an observation. Both examples come from the tips in the research-synthesis skill of Anthropic's Design plugin.